Real money moves even in your first trial of Linked billing, the beta that charges Claude API requests to a customer's Claude organization: a test customer pays like any other. In Python, the trial request needs the beta header, the user profile ID of the linked customer and a billing policy, all passed to `client.beta.messages.create`:

```python
message = anthropic.Anthropic().beta.messages.create(
    model="claude-opus-5-6",
    max_tokens=1024,
    messages=[{"role": "user", "content": "Hello, Claude"}],
    betas=["user-profiles-billing-2026-10-01"],
    user_profile_id="uprof_01HV9Z",
    billing_policy={"type": "billing_policy", "bill_to": "user_profile"},
)
```

A profile ID from a different linked customer would put the charge on that customer silently.